A Specialist from the closed Claude Science desktop app can be recreated by hand in Claude. To do so, make a new plugin and give it the same skills and instructions that the Specialist had. Claude then uses them in two situations: when they match the task, or when you pick a skill.